**Advisor tool for teams on Claude Haiku**

The advisor tool (beta, Claude API) gives developers who use a Haiku model, such as `claude-haiku-5-5`, a step up in intelligence without replacing it. Haiku remains the executor that carries out the task, and an Opus or Fable model is added as the advisor that it consults for guidance. The expected cost sits between two alternatives: it is higher than running Haiku alone, and lower than switching the executor itself to a larger model.